**Q: We're about to roll out Claude Desktop 3P 20.12914.0. We're console-managed, and Claude may act only on sites we allow. Anything to check for the built-in browser first?**

Review your allowed sites before devices update. From Claude Desktop 20.12914.0 on, Claude can open those sites in the built-in browser even if your allowed egress hosts leave them out. If you counted on the egress list to keep one of them closed, it won't do so after the update.

In the Enterprise Admin Console, the list is in **Organization settings** on claude.ai: open **Capabilities** in the **Desktop 3P** section, then click **Manage site permissions** under **Browser site permissions**. Remove any site that Claude must not open. Claude in Chrome uses the same site permissions.